**Do I have to paste a whole endpoint URL to connect Claude Desktop on 3P to Azure AI Foundry?**

Not for the standard endpoint. The managed-configuration key `inferenceFoundryResource`, shown in the app as "Azure AI Foundry resource name", holds the name of your Foundry resource, and that name is used to construct the endpoint URL. It is a string, available since version 1.2581.0. A full URL goes in a different key, `inferenceFoundryBaseUrl`, which is for a gateway or proxy in front of Foundry, and the resource name is still required then. If a bootstrap server delivers `inferenceFoundryResource`, the value by default applies only after user approval, unless machine-scoped device management set that server's address.